**When a background session misses the gateway you exported**

A Claude Code background session may not use the LLM gateway your terminal uses if the gateway exists only as a shell export. Forwarding needs the supervisor, which restarts session processes, to have been launched from a shell exporting that same gateway. It also needs one of four actions: backgrounding your session with `←` or `/background`, or, within your current directory, dispatching a session, waking a stopped one by attaching or replying, or running `claude respawn`. What gets forwarded, to the running process alone and never to disk, is `ANTHROPIC_BASE_URL` with `ANTHROPIC_CUSTOM_HEADERS` and the credential. Agent view is in research preview.